**Q: Once every issue is green, does the claude-for-legal vendor skill send the contract out through DocuSign automatically?**

No. Under Anthropic's vendor-agreement-review skill in the claude-for-legal repository, two conditions must hold before DocuSign comes up at all: the DocuSign MCP is connected, and the agreement is ready to sign, meaning all greens or all issues accepted. Even then Claude only offers to generate the envelope and to route it to signers in the right order per the escalation matrix, the team's rules for who approves what. Nothing is to be sent for signature without explicit instruction, because the skill treats "ready to sign" as the lawyer's call.